**Q: A colleague told me that any firm signing up for Claude for Financial Advisors gets a recurring usage credit, whenever it signs up. We don't have an Enterprise license. Did she get that right?**

No, the offer was narrower than that. In the Claude for Financial Advisors announcement, originally published September 14, 2026, Anthropic described a one-time usage credit, and it applied to firms that requested a new license before the end of September 2026. Its stated purpose was to help those firms get started with the advisor plugin. For firms without an Enterprise license, Anthropic said they could request one through a form, after which an Anthropic team member would reach out with next steps.